The intake summary written by `/legal-clinic:client-intake`, a skill in the legal-clinic plugin of Anthropic's claude-for-legal repository, is a starting point and not a final document. The law student who receives it is expected to read it, correct anything it mischaracterizes, and build the analysis of the case from it. The summary carries the label "[AI-ASSISTED DRAFT — requires student analysis and attorney review]" near the top.